**Q: Does an approval-gated payment tool play nicely with Anthropic's payments prompt block for Claude agents?**

Not when it's the agent's only payment tool. A tool that waits for a person's approval shows that person the request only after Claude calls it. Anthropic's "Payments, account numbers, and financial records" system prompt block tells Claude never to initiate or send a payment, so it is instructing Claude not to make that call.

There are two ways out. You can add a separate tool that merely requests or queues the payment, which Claude can call while following the block. Alternatively, configure the agent as one meant to send payments: remove the two sentences beginning `Never initiate` and `Prepare the payment request`, and have a person approve every payment call.